A freelance developer is building a small dashboard for a veterinary clinic chain, with one card per Anthropic API key. Each card should show a readable label, the key's state and its dates, and he needs realistic sample values to test the layout and date parsing.

The Admin API's Retrieve API Key endpoint (`GET /v1/organizations/api_keys/{api_key_id}`, which requires an Admin API key) supplies these details. Its example response includes:

```json
{
  "created_at": "2024-10-30T23:58:27.427722Z",
  "expires_at": "2024-10-30T23:58:27.427722Z",
  "key_type": "user",
  "name": "Developer Key",
  "status": "active"
}
```

He can use `name` for the card's title, `status` for its state and `key_type` for a secondary label. Both `created_at` and `expires_at` are timestamp strings with six fractional digits and a trailing `Z`, so his parser must accept that form. The values `"active"` and `"user"` are the ones this example shows.